# Code review: an unattended Claude Code job on Bedrock

A teammate submitted this script for a job that runs Claude Code 2.1.285 against Bedrock, with no permission mode configured anywhere:

```bash
claude plugin install <plugin>
claude -p "run the full test suite in the background and report failures"
```

The comments below rest on changes in that release, dated September 29, 2026.

**Line 1: the bundled server has no settings.** The plugin bundles an `.mcpb` MCP server with settings of its own, and nobody is present to open `/plugin` → Configure. The release added a `<server>.<key>=<value>` form to `--config`, which sets them at install time so the server starts without that visit.

**Line 2: the permission mode is implicit.** On third-party providers such as Bedrock, or with telemetry off, `claude -p` was changed to start in auto mode when no mode is configured. Python Agent SDK sessions got the same default. If auto mode isn't intended, pass `--permission-mode`, which overrides it.

**Line 2: the suite may be cut off.** Background Bash and PowerShell commands began stopping at their `timeout` when run with `run_in_background`. That is 30 minutes by default and at most 2 hours, and Claude is told when a command is stopped. Check the suite's duration against those numbers.

**Environment: the job never needs web pages.** `CLAUDE_CODE_DISABLE_WEB_FETCH`, added in this release, switches the WebFetch tool off.

Revised script:

```bash
claude plugin install <plugin> --config <server>.<key>=<value>
claude -p "run the full test suite in the background and report failures" \
  --permission-mode <mode>
```